**Q: A colleague says a Claude Managed Agents session can pick up skills straight from a mounted repo, without listing them on the agent. Really?**

Your colleague is right. `CMA_use_skills_from_a_repo.ipynb` in anthropics/claude-cookbooks shows skills being discovered from a mounted repository's root `.claude/skills/` directory at session start, with no `skills` field on the agent.

The notebook describes the layout that the scanner expects and the read-then-follow protocol. It also goes through the lifecycle rules: the skill cap, the single scan, and lazy nested discovery. To run it you need `GITHUB_TOKEN` set, and a fine-grained personal access token with public-repo read is enough.